A developer at a construction company keeps an inventory of documents that staff uploaded to Claude. An upload now returns 404, so he searches the event history for its removal and finds nothing. His report flags the file as unexplained.

He has checked only part of the trail. For a 404 on a `claude_file_...` ID, Anthropic's Compliance API lets him reconcile through the Activity Feed (`GET /v1/compliance/activities`), whose `activity_types[]` filter accepts activity-type strings. Three types matter:

- `claude_file_uploaded` and `claude_file_deleted`, for recent events on the file.
- `claude_chat_deleted`, for the chat the file was attached to.

The last check is needed because files deleted along with a chat have no `claude_file_deleted` activity. One gap remains: when the organization's retention policy deletes a chat, no `claude_chat_deleted` activity is recorded either.